After a long stretch with no events, an MCP client could be left holding a resume position older than the upstream system's retention window. It would then see `truncated: true`, meaning events were skipped, although nothing had happened. To prevent that false signal without extra traffic, fresh cursors ride on messages that are already sent periodically: empty poll results, push heartbeats and webhook refresh responses. The Model Context Protocol Events extension (SEP-3415, created 2026-10-05) describes this as the cursor advancing during quiet periods.